SEP-3398, the Model Context Protocol (MCP) release cycle proposal accepted 2026-10-14, treats its two sponsorship paths alike in review. A SEP (an MCP proposal) sponsored by a Working Group and one sponsored by the Core Maintainer group use the same queue, review schedule and acceptance requirements. Once a SEP is selected for discussion, the release manager invites all of its authors to the Core Maintainer meeting, plus the Working Group lead or the designated Core Maintainer, whichever applies.